No JSON payload is needed to archive an MCP tunnel through the Claude Admin API, because the tunnel's ID travels in the URL and the POST body is empty. The curl request sets the version header, the `mcp-tunnels-2026-05-19` beta header and a Bearer credential:

```bash
curl https://api.anthropic.com/v1/organizations/tunnels/$TUNNEL_ID/archive \
    -X POST \
    -H 'Content-Length: 0' \
    -H 'anthropic-version: 2026-10-21' \
    -H 'anthropic-beta: mcp-tunnels-2026-05-19' \
    -H "Authorization: Bearer $ANTHROPIC_API_KEY"
```

Running it archives the tunnel permanently. The endpoint being called is Archive Tunnel, which is deprecated and will be removed after a migration window.